**When the Billing tab appears**

The Billing tab in the Claude for government organization admin portal is not always part of the navigation. It appears when two conditions hold together: the billing account is active, and your own organization is active on that account. The billing account is the funding pool that pays for one or more organizations in a tenant.